To give an example agent business context, Anthropic's claude-cookbooks repository writes out sample data about a made-up company, TechStart Inc, under separate headings. Some cover the company's state: company overview, financial snapshot, team structure and key metrics. Others cover current priorities, compensation benchmarks, board composition and the competitive landscape. Recent decisions, upcoming decisions and risk factors follow, and a final heading lists available scripts. The document arranged this way is the CLAUDE.md context file of the Chief of Staff agent, part of the repository's Claude Agent SDK recipes.